When a Polish legal document needs its language, style and form edited, the Lawtern plugin in the Claude marketplace has a skill that applies Lawtern's own editing rules. The text might be an opinion, a pleading, a clause, a settlement, a contract, a set of terms and regulations, or a letter to ZUS, an office or another authority. The skill for this work is redakcja, and Lawtern notes that its output is not legal advice.